A small firm sells contract-drafting software to construction companies, and everything it runs lives in one Azure subscription. Its lead developer has been pasting long tender documents into a chat window by hand and now wants the product to send them to Claude automatically, without leaving Azure's way of addressing and authenticating services.

Claude in Microsoft Foundry fits this goal. It serves Claude models through Microsoft Foundry with Azure-native endpoints and authentication. Endpoints contain the name of the Foundry resource, the Azure object that holds security and billing configuration:

```
https://{resource}.services.ai.azure.com/anthropic/v1/*
```

The developer can make calls in three ways: with one of Anthropic's client SDKs, with direct HTTP requests such as cURL, or with the `ant` CLI. Long tenders suit this route because features such as the 1M-token context window are also available in Foundry.